Prompts asking for sandbox network access were approved automatically as of Claude Code 2.1.97 (April 8, 2026) in two modes, namely auto mode and bypass-permissions mode. On macOS, the same release made one of the sandbox's network settings start working. That setting is named as follows:

```
sandbox.network.allowMachLookup
```